**Contents of the `CURL_CA_BUNDLE` and `GIT_SSL_CAINFO` file**

The PEM file that `CURL_CA_BUNDLE` and `GIT_SSL_CAINFO` point to serves local Code sessions of Claude Desktop on 3P (third-party inference) on macOS. It holds the contents of `/etc/ssl/cert.pem` followed by every private CA certificate that `curl`, `git`, `pip`, and Python's `requests` library need. Store it under `/Library/Application Support/ClaudeCode/`, readable by every user and changeable only by administrators. With both variables set in Claude Code managed settings, those tools use this file in place of a CA file named in git's `http.sslCAInfo` setting, in pip's own settings, or on a `requests` session.